**The message behind a refusal goes out again**

Imagine an agent on a Claude message thread (beta) that gets `stop_reason: "refusal"`, rewords its message, and finds the text that caused the refusal in the next request anyway. The SDK thread helper takes back only what was passed to the refused call. Its next turn is a create request with the earlier conversation plus anything added through `thread.append(...)` (C#, Go: `thread.Append(...)`; PHP: `$thread->append(...)`) or supplied at creation. These are staged messages. To be rid of one that caused the refusal, start a new thread from `thread.params` without it.